With one sprint set aside for cost work, the developer of a music-catalog service needs an order of attack. Two agents run unattended: one tags new tracks through direct Claude API calls, and the other researches artist biographies in Managed Agents sessions. Neither may lose output quality.

For unattended agent work, the free levers (those that reduce spend without lowering output quality) have a ranking. Prompt caching is the largest and goes first. Batch processing is the second largest: it takes 50% off every token, cache reads and writes included, and returns results asynchronously within 24 hours.

Batching is not available for Managed Agents sessions, so the biography agent cannot get that discount. The tagging job is the candidate, provided its work fits single-shot requests, because a batch request cannot run a tool loop partway through.